**How a Plugin with an MCP server or CLI is classified**

A Plugin version that declares an MCP server, a CLI, or something counting as one is labeled `remote` by the Claude Plugins API for Claude Enterprise organizations. A version outside that class may be `privileged`, for instance because it declares a hook, and one that fits neither class is `contained`. An unclassified version shows `null`. If Markdown text or frontmatter that could change the result could not be read or was past a size limit, the label is never `contained`. The Plugin object reports this for its served version in `reach`.